**Planning memo: adopting the Claude bash tool for an internal engineering assistant**

*Proposal.* Add the bash tool to our Claude API requests so that Claude can ask our application to run shell commands and read the results. We would use `bash_20250124`, which is the current version. The tool has stable status.

*Backlog fit.* Our candidate tasks map onto the tool's four intended uses.

| Task | Category |
| --- | --- |
| Build the project and run its tests and development tools | Development workflows |
| Run maintenance scripts, manage files and automate recurring tasks | System automation |
| Process files, run analysis scripts and manage datasets | Data processing |
| Install packages and configure environments | Environment setup |

*Model choice.* The tool does not tie us to one model. Supported Opus models are `claude-opus-4-5-20251101`, `claude-opus-4-6`, `claude-opus-4-7`, `claude-opus-4-8`, `claude-opus-5`, `claude-opus-5-5` and `claude-opus-5-6`. On the Sonnet side the options are `claude-sonnet-4-6`, `claude-sonnet-5`, `claude-sonnet-5-5` and `claude-sonnet-5-6`. Haiku is covered by `claude-haiku-4-5-20251001` and `claude-haiku-5-5`. Support extends to `claude-fable-5`, `claude-fable-5-1` and `claude-fable-5-2`, and to `claude-mythos-preview`, `claude-mythos-5`, `claude-mythos-5-1` and `claude-mythos-5-2`.

*Data retention.* For zero data retention (ZDR), the bash tool is eligible, and that eligibility comes with a condition: restrictions apply to Covered Models. The tool is client-side, so the commands execute in our own environment.

*Work to schedule.* Since execution is ours, the project has to supply the environment in which the builds, scripts and package installations in the table will run.